After a merger, a retail-analytics group owns two product-description generators. One reaches Claude through Microsoft Foundry and the other through Amazon Bedrock. The new engineering lead wants one way to record every Claude request from both, and wants to avoid anything still in beta.

OpenTelemetry tracing with the Anthropic SDK meets both conditions. The SDK emits a span, a record of one operation, for each request that it sends, and the application's exporter delivers the spans to an observability platform. The feature's status is stable on each of these platforms:

- Claude API
- Amazon Bedrock
- Amazon Bedrock (bedrock-runtime)
- Claude Platform on AWS
- Claude Models on Google Cloud (Anthropic managed)
- Claude Models on Google Cloud (Google managed)
- Microsoft Foundry

Both generators are covered as they stand. Each team begins by upgrading to the latest Anthropic SDK for its language.